**Q: Our Claude Enterprise org has model restrictions and custom roles all set up. Those come along when we switch to Claude Desktop on our cloud provider, right?**

No. Model settings and custom roles remain in your Claude Enterprise organization. Claude Desktop on 3P, the deployment where the desktop app sends inference through a third-party provider you configure, needs model access set again in its own configuration.

The models that users see in the model picker come from the `inferenceModels` setting. If you use the Enterprise Admin Console, a console policy can narrow that list for each group, so different groups can be offered different models from `inferenceModels`.